Why would a scheduled task's cloud run produce no exported OpenTelemetry data on Claude Enterprise? In the unified Claude experience (chat and Cowork together), such runs count as Cowork sessions in the cloud for this rule, as does the cloud-run portion of a chat. Export from cloud Cowork sessions is off for any organization that uses customer-managed encryption keys (CMEK).